**I can see Claude Code wants permission for something, but it won't let me answer while I'm halfway through typing my next message. Is that a bug?**

That behavior is intended. Claude Code 2.1.339 (December 7, 2026) changed permission prompts, and the questions Claude asks you, so that they wait whenever an unsent message is sitting in the prompt. You have three ways to get to the waiting prompt: send your message, clear it, or stash it by pressing Ctrl+S. Once you've done any of those, you can answer the permission request or question. If you aren't sure your version includes this change, `claude --version` prints the one you have installed.